**What does a "blocking" session actually look like? I keep hearing that one can stop a claude.ai project from being deleted via the Compliance API.**

One concrete case is the session of a thread that is connected to the project owner's computer. If a project in the new projects experience has such a session, the Compliance API's Delete project endpoint (Claude Enterprise only) answers 409 Conflict and deletes nothing. That thread is an example, so don't assume it is the only kind of session that can block the call. A project with more than 5,000 sessions can be refused with the same 409. Classic projects also return 409, but for another reason: chats are still attached to them.